A client service associate signed in to the firm's CRM through Claude last week, yet in today's chat its data isn't available, and he can't tell whether he needs to sign in again. The `/pre-meeting` skill in Anthropic's Claude for Financial Advisors plugin gives Claude a rule for reading this situation from the entries that the `ListConnectors` tool returns: look at `enabledInChat`, not `connected`.

An entry showing `connected: true` with `enabledInChat: false` means the system is authenticated but switched off for this particular chat. The skill has Claude tell the advisor that they can enable it right there, rather than reporting the system as unconnected. When the `connected` field is missing or `null`, the skill treats the status as unknown, not as disconnected.